**`/loop` interval syntax in Claude Code**

A `/loop` interval in Claude Code can be written in two positions: before the prompt as a bare token like `30m`, or after it as a clause like `every 2 hours`. The supported units are `s` for seconds, `m` for minutes, `h` for hours, and `d` for days. Because cron has one-minute granularity, seconds are rounded up to the nearest minute. An interval with no clean cron step, such as `7m` or `90m`, is rounded to the nearest interval that has one, and Claude tells you what it picked.